A nightly job at a property management firm has Claude sort maintenance requests with tools. When a run breaks partway, Omar wants his code to notice the failure and go again, and he wonders whether he must build a fresh runner.

With the beta tool runner in the Anthropic TypeScript SDK, he can keep the same object. The promise from `BetaToolRunner.done()` rejects if the run fails, and leaving the loop over a stream that has failed counts as a failed run. After that, the runner can be iterated again. A later `done()` call returns the promise for that next run, so Omar calls the method anew and doesn't reuse the rejected promise.

```ts
async function runOnce() {
  for await (const message of runner) {
    console.log('Message:', message);
  }
  return runner.done();
}

const finalMessage = await runOnce().catch(() => runOnce());
```